An empty directory is all that exists so far for a veterinary clinic's appointment-reminder agent. The clinic's software vendor runs everything else through Terraform and wants the smallest configuration that connects to the Claude API.

The Anthropic Terraform provider (in beta) needs three pieces: a `required_providers` entry inside the `terraform` block, a declared variable for the organization ID, and a provider block that uses the variable.

```hcl
terraform {
  required_providers {
    anthropic = {
      source  = "anthropics/anthropic"
      version = "~> 0.3.0"
    }
  }
}

variable "organization_id" {
  type = string
}

provider "anthropic" {
  organization_id = var.organization_id
}
```

The `~> 0.3.0` constraint is a placeholder to be replaced with the newest minor version on the Terraform Registry. On the Claude API, `organization_id` is required, and the environment variable `TF_VAR_organization_id` can supply the variable's value.